**Q: I've been rejecting any `tasks/update` whose keys don't exactly match everything my MCP task is waiting on. A colleague says that's too strict. Who's right?**

Your colleague is closer. SEP-2663, the MCP Tasks Extension proposal created 2026-04-27, handles extra keys and missing keys separately.

For extra keys, a server SHOULD ignore any `inputResponses` entry mapped to a key that is not currently outstanding for the task. That includes keys that were never issued, keys that have already been answered, and keys whose request has been superseded.

For missing keys, a server MAY accept a partial set of responses, meaning a strict subset of the currently outstanding keys. If three requests in `inputRequests` are pending and the client answers one, the server is permitted to accept it, but not required to. SEP-2663 is a Final historical record, and the current MCP specification is authoritative.